**We run Claude Code on Amazon Bedrock. Is there any way to deliver managed settings remotely, like server-managed settings do?**

Yes, through a self-hosted Claude apps gateway. It offers equivalent remote delivery for deployments on Amazon Bedrock, Google Cloud's Agent Platform, Microsoft Foundry and Claude Platform on AWS. Clients signed in to the gateway pull their managed settings from it, not from `api.anthropic.com`.

Plan for one difference at startup. A Claude Code client that can't reach the gateway when it launches exits with an error; it does not fall back to cached settings. The hourly background refresh behaves the same on the gateway and on `api.anthropic.com`: it is fail-open on both.